Kwame, an event planner with a wrist injury, has put his mouse away and does everything from the keyboard. While editing a conference schedule, he can move, duplicate and delete items with shortcuts, yet he finds no key that drops a fresh text box onto the page. He has been duplicating existing text and overwriting it.

His schedule is in Claude Design, which pairs a conversation with a canvas. The canvas holds artboards, and each artboard holds layers such as text, shapes and images. Placing a new text layer, artboard, shape or note on the canvas needs a mouse or trackpad, which is a known limitation.

The keyboard route is to ask Claude to add it, for example, "Add a text layer under the title that says Registration opens at 8." Kwame can then Tab to the layer inside its artboard and press Return (Enter on Windows) to edit it.